**Q: Where does the Claude Messages API tell me how many server tool requests were made? I see token counts in the usage data, but I'm not sure which field to look at for tools.**

Look at `server_tool_use` in the `MessageDeltaUsage` object. That field gives the number of server tool requests, and its type is:

```
server_tool_use: ServerToolUsage or null
```

The value is either a `ServerToolUsage` object or null, so check for null before reading from it. It sits in the same object as the cumulative token counts, such as `input_tokens` and `output_tokens`, but it counts requests instead of tokens.